Adaeze maintains a documentation site and is setting up an agent to hunt for outdated phrases. She wants to adjust the text-search and file-reading tools one at a time, but she is unsure what to call each one. Her draft says "search" and "open_file".

In Managed Agents, such adjustments are overrides in the `configs` array of the `agent_toolset_20260401` toolset, the entry in `tools` that configures built-in tools. Overrides exist for tools including `bash`, `edit`, `read`, `write`, `glob`, `grep` and `web_fetch`. Each override requires `name`, set to exactly the tool's name. A `type` field carrying the same string is optional.

```json
{
  "type": "agent_toolset_20260401",
  "configs": [
    {"name": "grep", "enabled": true},
    {"type": "read", "name": "read", "enabled": true}
  ]
}
```

Both forms are valid. She sends this to the Claude API's beta Create Agent endpoint (`POST /v1/agents`) with `managed-agents-2026-04-01` in the `anthropic-beta` header.